**Trace: one identity token, from App Engine to the Claude API**

An App Engine service runs as `inference-worker@my-project.iam.gserviceaccount.com` and uses Workload Identity Federation, which swaps a Google-signed identity token for a short-lived Claude API access token. Two setup stages are already complete: Google's issuer `https://accounts.google.com` is registered with Anthropic, and the Google service account is bound to an Anthropic service account. The trace covers the third stage, the exchange.

**The request.** The service asks the metadata server, which returns a signed token on demand:

```text
GET http://metadata.google.internal/computeMetadata/v1/instance/service-accounts/default/identity?audience=https://api.anthropic.com&format=full
Metadata-Flavor: Google
```

The `format=full` parameter is included so that the token contains the `email` claim. With the gcloud CLI, the alternative is `gcloud auth print-identity-token --audiences="https://api.anthropic.com" --include-email`.

**The payload.** Decoded, the token reads:

```json
{
  "iss": "https://accounts.google.com",
  "aud": "https://api.anthropic.com",
  "sub": "104892...",
  "azp": "104892...",
  "email": "inference-worker@my-project.iam.gserviceaccount.com",
  "email_verified": true,
  "exp": 1775527120
}
```

**The match.** A federation rule is the Anthropic resource that ties token claims to an Anthropic service account. This service's rule lists two claims, as a rule for a Google service account should. `sub` is the account's opaque numeric unique ID, and `email` is its human-readable address.

**The exchange.** The service presents the Google token at `POST /v1/oauth/token` and receives the short-lived access token that it uses to call the Claude API.